**Retiring a home-made wrapper around every call**

At a travel booking startup, Tomás maintains a helper function that wraps each call his TypeScript app makes to Claude. The helper runs a bit of shared logic, and teammates keep forgetting to use it when they add new calls. His project is pinned to version 0.2.0 of the Anthropic Foundry SDK for TypeScript.

The feature to look at is client middleware. Middleware is the general name for code that plugs into a client instead of being repeated at every call site. Version 0.3.0 of the Anthropic TypeScript Foundry SDK, released on 2026-06-05, added support for middleware in the client.

Since his pinned 0.2.0 dates from 2025-11-18 and predates that addition, Tomás first has to upgrade to at least 0.3.0. That same release also marked Claude Opus 4.1 as deprecated, so he should check which model his calls name.